**Q: So I was working with a Bundle credential through the Claude Tag API and hit a 403 saying `claude_tag_credentials_not_enabled`. What's going on, and can anybody still get rid of the credential?**

That error means Bundle Credentials are not enabled for your organization. The beta Claude Tag API reports this condition with HTTP status 403 and the error code `claude_tag_credentials_not_enabled`. The accompanying details object, `BetaClaudeTagCredentialsNotEnabledErrorDetails`, holds nothing beyond the same `error_code` value.

Removal is still possible outside the API: an organization owner can delete the credential in claude.ai. If deleting it is your goal and you aren't an owner, ask someone who is to do it there.